**Moving a spreadsheet eval into a hillclimb report**

Suppose a team tracks a meeting-notes prompt in a spreadsheet, with one row per prompt version and columns for quality and cost. Each part of that sheet has a home in the `hillclimb/v2` schema behind `report.html`.

**Graded and runtime columns.** Declare these in `.claude/hillclimb/<flow>/_state.json`. The built-in adapter passes `metrics` and `perf_fields` through from that file, which spares the team from writing an adapter.

```json
{
  "metrics": [
    { "id": "action_items_captured", "label": "Actions", "kind": "binary" },
    { "id": "errors", "kind": "float", "scale": 5, "better": "lower" }
  ],
  "perf_fields": [
    { "id": "cost_usd" },
    { "id": "out_tokens" }
  ]
}
```

The first `id` is the key used in `scores{}` and would also be the display name. At 21 characters it exceeds the 14 recommended for the narrow legend, which truncates with an ellipsis, so it gets a short `label`. The second metric runs from 0 to 5 and improves downward. It overrides the float `scale` default of 10 and the `better` default of `"higher"`.

Omitting `perf_fields` would bring back all six default columns: `cost_usd`, `in_tokens`, `out_tokens`, `web_searches`, `tool_calls` and `latency_s`.

**Version rows.** Each becomes a `Variant` in `state.json`, and `{ "id": "v1" }` is sufficient. The sheet's notes fit the optional `label` and `description` strings. The "what changed" column maps to `target`, one of `"system_prompt"`, `"skill"`, `"tools"` or `"code"`.

**Averages.** Leave the spreadsheet's computed means behind. The UI derives any metric present in `examples[].results` from those rows and ignores a copy in `Variant.metrics`, which is reserved for summary-only numbers.